**Opening an empty tab and getting its identifier**

When browser work in the Claude Messages API needs another tab, one action of the browser toolset creates it. The tab starts empty, and the action returns its tab_id. Other browser tools, `navigate` for example, accept a `tab_id` field that names the tab to act on. A call that opens the tab is represented by `BrowserNewTabToolUseBlock`, with an `input` of type `BrowserNewTabInput`, and the tool is named `new_tab`:

```
name: "new_tab"
```